**I figured the Claude API would handle the OAuth login for a protected MCP server once I gave it the URL. Doesn't it?**

No. With the MCP connector (beta), which links the Messages API to remote Model Context Protocol (MCP) servers, you complete the OAuth flow yourself before calling the API and refresh the token as needed. Put the resulting access token in `authorization_token`, beside `type`, `url` and `name` in the server definition:

```json
{
  "mcp_servers": [
    {
      "type": "url",
      "url": "https://example-server.modelcontextprotocol.io/sse",
      "name": "authenticated-server",
      "authorization_token": "YOUR_ACCESS_TOKEN_HERE"
    }
  ]
}
```

The request also needs a matching `mcp_toolset` entry in `tools`. For a detailed explanation of the OAuth flow, read the Authorization section of the MCP specification.